**The migration window of a Claude Enterprise domain claim**

The migration window is the period in which personal Claude accounts covered by a Claude Enterprise domain claim can be migrated into the Enterprise workspace. It lasts 30 days, counted from the date the admin initiates the claim. The length is fixed, and setting a custom deadline is not supported. All accounts covered by the claim share a single deadline date; the window is not a rolling timer that runs separately for each user.